Once a repository is renamed or deleted, its old name can be reused by someone else. For that reason a Workload Identity Federation rule on the Claude API, which lets a workload exchange its identity token for an access token, should favor IDs when it identifies that workload. In the Anthropic Terraform provider, narrow the rule by repository, owner, branch or environment, and triggering event, using the `repository_id` claim for a GitHub Actions repository. These values go in the rule's `match.claims`.